For gains made while iterating on a Claude API prompt to be checked on held-out cases, the cases you tune on and the cases you hold back have to come from one population. Sorting them by how they scored at baseline breaks that. Random assignment preserves it, with stratification on each case's first tag, `tags[0]`. This random stratified draw is the required way to make the train/test split for any eval that will be hillclimbed (improved round by round) using a split.